**Two assumptions that break when Claude cost is itemized**

Code that parses Claude cost pages often assumes that the request count is a number and that a page never exceeds `limit` rows. Both assumptions fail once a query to `GET /v1/organizations/analytics/cost` splits spend by kind of charge or by kind of token. With `group_by[]=cost_type` or `group_by[]=token_type`, the Usage and Cost Analytics API (beta) sets `cost.requests` to `null` throughout and doesn't apply `limit` to the extra rows those two dimensions create.